The New Relic connector for Claude lists ten tools whose names begin with `analyze_`:

- `analyze_deployment_impact`
- `analyze_entity_logs`
- `analyze_errors`
- `analyze_github_newrelic_gaps`
- `analyze_golden_metrics`
- `analyze_kafka_metrics`
- `analyze_service_dependencies`
- `analyze_threads`
- `analyze_trace_anomaly`
- `analyze_transactions`

They appear in the tools list of the connector's Claude marketplace page, together with its query, report, retrieval and listing tools. The connector as a whole is read-only and works with the live observability data the connected New Relic user can access.